Two developers at a parking garage operator want agents that can use gate-control tools found only on the company network, with the agent server running in-house. One has never been granted the product. The other was added last month to a partner team's organization that already uses it.

What they want is self-hosted Claude Managed Agents, whose server connects from inside the network to Model Context Protocol (MCP) servers, the services that give agents tools for other systems. Access is by request, so the first developer contacts the company's Anthropic account team. The second belongs to a Claude Console organization that already has access, so she signs in to the Claude Console at https://platform.claude.com and switches to that organization.